No budget value fixes a Claude API request sent to a model that lacks extended thinking, because the fixed-budget mode itself is what the model rejects. The request has to be migrated from `budget_tokens` to adaptive thinking, with effort controlling thinking behavior. This situation is identified by a 400 `invalid_request_error` carrying the text:

```text
"thinking.type.enabled" is not supported for this model. Use "thinking.type.adaptive" and "output_config.effort" to control thinking behavior.
```